A product strategist leaves remote brainstorming calls with ideas half remembered. He wants the group to see the discussion take shape during the call, without creating a document anyone has to keep forever.

The Claude Code team uses whiteboards in Claude Meetings (beta) for this, as Kevin Martin describes in his December 16, 2026 claude.com article. When the team joins a call with Claude, it asks Claude to start a whiteboard so it can visualize the discussion and track its collective thoughts. The whiteboard often becomes raw input for another working session, and the team discards it once it has been processed.

That makes the whiteboard an ephemeral artifact in the team's terms: something Claude makes that is useful for a short period and is not maintained. The team treats it as a temporary catch-all.